Imagine an agent loop on the Claude API in which a low-priced Claude model attempts a task and gets it wrong. Its tokens are billed anyway, the retry is billed next, and the mistake may cost something further downstream. A model that wraps up the same job in fewer turns can come in under that total. This is how the Claude model with the higher sticker price can end up as the cheaper option.